**Meeting minutes: getting Claude Enterprise adoption figures to department heads**

*Present:* Mei (primary owner of the Claude Enterprise organization), Owen (internal tools), Lucia (training).

**1. Figures for this week.** Lucia wants a look at engagement before her Thursday session and does not write code. Owen pointed her to the Analytics dashboard in claude.ai (https://claude.ai/analytics/activity), which shows engagement and adoption data inside the product.

**2. A recurring export.** Department heads want the numbers in the company's own reporting tool. Owen will use the Claude Enterprise Analytics API, the API intended for Claude Enterprise organizations that need engagement, adoption and cost data across chat, projects, Claude Code and other Claude products. He ruled out the Claude Code Analytics API, which is part of the Admin API and reports daily Claude Code productivity per user for organizations on the Claude Platform.

**3. The key.** The export needs an Analytics API key, and Mei created it during the meeting. She opened the API settings page in claude.ai (https://claude.ai/admin-settings/api-access), found as **API** under **Organization settings**, and turned on the **Analytics API** toggle. In the **Keys** section she clicked **Create key**, named the key, chose the `read:analytics` scope and clicked **Create**. The displayed secret went into the secrets manager.

**4. Boundaries of the export.** Lucia asked whether the export would contain what people wrote to Claude. Owen explained that conversation content, individual user actions and raw activity events are governance and auditing data, which the Compliance API serves. The group needs adoption figures only, so that API is not part of this project.

*Action:* Owen builds the export.